**I'm new to administering Claude Desktop. Our devices now take their configuration from the admin console, and users say the build servers we set up are sometimes missing from the picker right after they open the app. Why would that happen?**

Those ready-made entries come from `sshConfigs`, the key that puts named SSH connections in the environment picker. Once a device has moved from its managed profile to an Enterprise Admin Console organization, users get the console's connections plus any defined in Claude Code's managed settings on the device. Connections from the old profile or its bootstrap server are no longer included. At each launch, the console's connections are absent until Claude Desktop finishes downloading the console's configuration, which accounts for the gap your users see.